From months to hours: that is how far frontier AI models are shrinking the gap between a vulnerability and its exploit, according to Anthropic. Quicker bug finding and fixing goes to defenders who use the tools, but adversaries also pick up speed, either by adopting the same tools or by waiting for a defender's patch and reverse-engineering it into an exploit. Anthropic made this claim on May 27, 2026, in "Zero Trust for AI agents."